A platform engineer reviews a colleague's pull request that restarts Claude's work whenever the server pauses a long turn. The restart sits inside `while True:`, and she wants a hard ceiling before approving it.

The Claude Cookbook zoom-tool notebook (published November 22, 2025) shows a bounded version for the Anthropic Python SDK's beta tool runner, which at that date did not resume turns that stop with `pause_turn`. An outer `for` loop runs at most five times. Each pass creates the runner, iterates over it, takes the final message from `until_done()`, and leaves unless the turn was paused. Re-entries are thereby bounded like the tool loop itself, which `max_iterations` limits.

```python
for _reentry in range(5):
    runner = client.beta.messages.tool_runner(
        model=model, max_tokens=8192, tools=[zoom],
        messages=messages, max_iterations=20,
    )
    for message in runner:
        pass  # inspect tool calls here
    final = runner.until_done()
    if final.stop_reason != "pause_turn":
        break
    snapshot = {}
    runner.set_messages_params(lambda params, _out=snapshot: (_out.update(params), params)[1])
    messages = [*snapshot["messages"], {"role": "assistant", "content": final.content}]
```

The last three lines replay the transcript for the next pass.